A 400 error that appears after a developer tries to bring back a `budget_tokens` thinking budget on Claude Opus 5.6 comes from the value `"enabled"` in `thinking.type`. That value selects extended thinking, which the Claude API refuses on every Claude 4.7 or later model. Returning from adaptive thinking, where `output_config.effort` sets the depth, is therefore impossible on those models. Claude Opus 4.6 and Claude Sonnet 4.6 differ: they still accept `"enabled"` as a deprecated setting, so rollback exists there but is absent from Claude 4.7 onward.